**Our parser crashed on `"actor": null` in a flagged message. Is that a bug in the API?** We were hoping that field would name the employee who typed the prompt.

That value is expected. In a message read from the Safety Cases API (beta, part of the Compliance API), `actor` holds the sender that Anthropic recorded. There is at most one sender per message, and `actor` is `null` when Anthropic recorded none, so make the field nullable.

A populated `actor` doesn't settle who wrote the prompt either. On Claude Platform it can be an account, a workspace key, or a service account, and on Claude Platform on AWS or Claude Models on Google Cloud (Anthropic managed) it names the cloud caller. To find the person behind the prompt, use your own logs.